Reviewing a pull request, security engineer Hana sees that a colleague wants to stop tracking a long hexadecimal host name. The change lets their customer portal be framed by `https://*.claudemcpcontent.com`.

She rejects it. The portal is embedded in an MCP App, whose view Claude serves from a sandbox host, a subdomain of `claudemcpcontent.com` that belongs to the connector. Other connectors' views load from hosts under the same domain. Putting that wildcard in the `frame-ancestors` directive would let the MCP Apps of other connectors frame the portal.

The header should name only the connector's exact sandbox host, alongside `https://claude.ai`:

```text
Content-Security-Policy: frame-ancestors https://c3d80a4ed901ee05b21755a88273b4a4.claudemcpcontent.com https://claude.ai
```

The hexadecimal host shown is an example to replace with the team's own. Their server sets `ui.domain` on the view's `ui://` resource, because otherwise the host differs between conversations.